**For the bug-finding step, I assume I have to write my own functions to open and search files?**

You don't. In the Claude Cookbook's vulnerability detection agent (April 2026), the find loop, the agentic step that hunts for memory-safety bugs, is built with the Python Claude Agent SDK and uses Claude Code's built-in tools: `Read`, `Grep` and `Glob`. The tutorial chooses these in place of hand-rolled file access, so the agent reads the source code through tools that already exist and then reasons about which inputs could corrupt memory. You tell the notebook where the code lives through its `TARGET_DIR` variable. If that directory holds a real codebase, you need authorization to assess it.